**Zoho Projects MCP connector: changing records**

The Zoho Projects MCP connector is not limited to looking up information. Its Claude marketplace listing says: "With the required permissions, it can also create, update, assign, and manage projects, tasks, milestones, and time entries." The permissions condition covers all four actions and all four record types, so this Model Context Protocol (MCP) connector makes such changes only when those permissions are in place.